The break called `system_and_tools_changed` shows up in `prefix_diff.py` as a system change plus a tools change, with messages untouched; its kind is `multiple`. It belongs to preserved thinking on the Claude API, where a replayed `thinking` block verifies only against an unchanged earlier conversation. Two situations produce it: a connector that lands on request 2, and a restart or resume that derives the system prompt and tools afresh. The harness must replay its stored prompt and tool text across restarts, and across model switches too.